Getting a second model to try a request that Claude declined takes two things in the Anthropic SDK. First, the request has to go through `client.beta.messages`, or that path's equivalent in your language, such as `client.beta().messages()` in Java. Second, you have to register the SDK's built-in refusal-fallback middleware, an interceptor that stays inactive otherwise. With both in place, a response carrying `stop_reason: "refusal"` triggers an automatic resend to a fallback model. Handle refusals in streaming code anyway, since the middleware can pass one straight back on a streamed request without trying again.